Two threads of a film festival's scheduling agent work during the same ten minutes, one on venues and one on screening times. The developer, writing in Go, wonders whether the festival's runtime cost covers ten minutes or twenty.

It covers ten. On Claude Managed Agents (beta), the session's `usage.active_seconds` is the running time on which runtime cost is priced, at a list rate of $0.08 USD per hour. When concurrent threads are active together, the session-level figure counts the overlapping stretch once.

The Go field is `Usage.ActiveSeconds`, the same as in C#, while Java and PHP spell it `usage.activeSeconds`. Thread retrieval responses also carry an `active_seconds` value on each thread's own `usage`, but the festival's runtime estimate should read the session's value, since adding up the threads would count shared time more than once.